**If I land on the correct answer in a cold-call-prep drill, Claude just moves on to the next question, right?**

Only if your reasoning was sound too. The `cold-call-prep` skill in the Law Student plugin of Anthropic's claude-for-legal repository drills students on questions a professor is likely to ask about a case, and it treats a right-but-sloppy answer as its own situation. Its instruction to Claude there is "don't let it slide." Claude is to ask you to explain, and the skill's sample wording is: "You got there, but explain — why does the court's reasoning support that?" Acknowledging the answer and advancing to the next question is reserved for a response that is both right and well-reasoned.